An operations manager at a site called Fairview gave the plant's dashboard a friendlier name, and one morning a second dashboard appeared. The Claude for Manufacturing plugin finds its live dashboards by a stored URL first and by exact title second. A renamed artifact breaks the title lookup, so if the stored URL is also lost, the next run finds nothing and creates another dashboard.

The plugin's rules tell the skill to say so whenever it creates a dashboard on a run that is not the first: *"No dashboard titled 'Fairview: Operations Command Center' was found, so a new one was created. If you renamed the old one, its history is still there; rename it back and delete this one."* The manager's fix is in that message: restore the original title on the old dashboard and delete the new one.